**Will it work with what is already installed?**

A revenue operations lead likes the idea of new internal tools, but her customer records, team messages, and analytics already live in established systems. She does not want to replace them, and she asks where the logins for those systems would be held.

Major, the Claude-powered platform for internal apps and agents on the Claude Marketplace, addresses both points in its listing under "Use the systems you already have." It says a company can connect its CRM (customer relationship management system), chat, data warehouse, database, and other tools. The credentials for those connections are kept server-side.

So the way to bring her customer records into a Major app is to connect the existing CRM. The list ends with "other tools," so connections are not limited to the four kinds named.